A private equity target keeping less than 85% of its beginning annual recurring revenue (ARR) before expansion, or less than 100% after expansion, falls in the concerning range. On the measure before expansion, gross retention, more than 90% counts as good and more than 95% as best-in-class. On the measure after expansion, net retention (NDR), the good mark is above 110% and the best-in-class mark is above 120%. These cutoffs are the retention benchmarks of Anthropic's `unit-economics` skill in the private-equity plugin of anthropics/financial-services.